If the key your Rust program uses for the Claude API lacks a single-workspace scope, tell the API which workspace you mean. One option in Anthropic's beta SDK is to build the client so that it carries the workspace: `anthropic::ClientBuilder::from_env().default_header("anthropic-workspace-id", id).build()?`. Be aware that the Admin API refuses this header. The other option repeats the workspace on every request, by calling `.workspace_id("wrkspc_...")` on its params.